**A policy notice that arrives mid-session**

Kwame, a mobile developer, was well into a Code session in Claude Desktop when a message appeared beginning `Your organization's policy isn't fully applied on this computer`. He had thought such checks ran only at the start.

Claude Desktop does ask when it starts Claude Code whether Claude Code applies the policy values that it sent. If Claude Code answers no, Claude Desktop 19.56994.0 or later checks again after each turn. A limit can therefore be reported missing later in a session, which explains the timing.

The repeated check also reports recovery. Once no limit is missing, a session that showed the message adds "Your organization's policy applies on this computer again." Kwame's session continues throughout, and he can tell his administrator which limits the message named.